**Q: What changes if I put the Chat SDK × Claude Managed Agents analyst somewhere besides the browser? Will messages look the same?**

You add the Slack, Teams, Discord, Telegram or WhatsApp adapter from Vercel's Chat SDK next to the web adapter in `src/bot.ts`. The bridge to the Managed Agents session doesn't change.

Appearance changes in two ways. The "Brief ready" JSX card starts rendering natively on the platform. The tool-call trace, a fenced `tools` block that the web page shows as a collapsible list, stays raw text there, so you filter or restyle it per surface. These platforms are also webhook surfaces, so the handler has to ack in seconds, post later, and keep a mapping from platform threads to sessions.